Moving a fitness-coaching app's Claude call over to the pre-release endpoint looked like a one-line edit. The Java developer changed `client.messages()` to `client.beta().messages()`, left the request-building code alone, and now the request object no longer suits the call, even though its class name looks right.

The name is right and the package is wrong. The Claude API Java SDK defines `MessageCreateParams` twice, once in `com.anthropic.models.messages` and once in `com.anthropic.models.beta.messages`. The import must match the client path being called.

```java
// for client.messages()
import com.anthropic.models.messages.MessageCreateParams;
```

```java
// for client.beta().messages()
import com.anthropic.models.beta.messages.MessageCreateParams;
```

The coaching app now calls the beta path, so the fix is to replace the first import with the second. Unlike `BetaMessage` or `BetaStopReason`, the beta `MessageCreateParams` carries no `Beta` prefix, which leaves the package name as the thing to check.